Priya administers AI tools at a logistics company, and her director asked whether there was now a way to label their claude.ai projects from internal software, and since when. She needed a date and a status to put in her reply.

Anthropic announced the Admin API for project tags in the claude.com changelog on Dec 10, 2026. The entry, titled "Admin API for project tags is now available," carried a Beta label and stated that the feature was in beta for eligible Claude Enterprise organizations. Priya could therefore tell her director two things: the capability was released in beta, and access depended on their Claude Enterprise organization being eligible. The changelog filed the item under the Claude product, for IT and admins, with Enterprise as the account type.